# How Claude Tag settings combine across levels

Claude Tag settings can be stored at more than one settings level, such as a Slack channel or a Slack workspace. The Claude API's beta organization endpoints resolve them by two different rules.

**Nearest level wins.** For `enabled`, `environment_id`, `guest_policy` and `model`, the nearest level that sets a value decides. Take `model`, a string of 1 to 128 characters that holds a model identifier or the name of a model line that the organization is entitled to for Claude Tag. Null clears it at a level. If no level sets it, Claude uses the product's default model.

**Text accumulates.** The `instructions` setting works differently: the text of every level that sets it is joined, broadest first. A channel's instructions therefore add to its workspace's and do not replace them. A value may be up to 8,192 characters once leading and trailing white space is trimmed, and null or blank text clears it.

**Where a value came from.** Set Up Slack Channel (`POST /v1/organizations/claude_tag/slack_channels`) returns a `BetaClaudeTagSlackChannel` object of type `slack_channel`, whose fields include `id`, `created_at`, `settings`, `slack` and `sources`. The `settings` field shows what the channel itself stores or, with `include_inherited`, what applies in it. For each setting, `sources` names the level behind the value. Its types include:

- `slack_channel`, meaning the addressed channel itself.
- `slack_workspace`, a workspace of the organization, identified by a value starting with `slws_`.
- `slack_parent_channel`, the channel that a code channel was started from. A parent contributes `instructions` and `environment_id` and nothing else, so it never supplies a model.